A smart-home controller defines new device tools on the fly as users pair lamps and thermostats. Its developer keeps a side ledger of every addition and withdrawal, replaying it after each history summary.

The Claude API can do that bookkeeping. Send the on-demand compaction request (beta `compact-2026-09-04`) with the `inline-tools-2026-09-15` beta header as well. The returned `compaction` block then has a `tool_changes` field recording the net tool changes of the summarized messages. Return the block unmodified and include `inline-tools-2026-09-15` on every request that contains it. The changes carry over by themselves, so none should be re-declared.

Check for the field before retiring the ledger. A block without `tool_changes` carries no tool changes, and they must be re-declared in a `role: "system"` message directly after the new `user` turn of the request that adopts the block.